**Who wrote agent-sdk-dev, and which version is it?**

Ashwin Bhat of Anthropic is the author of agent-sdk-dev, whose full name is the Agent SDK Development Plugin, and its README lists the version as 1.0.1. The plugin lives in the `plugins/agent-sdk-dev` folder of the anthropics/claude-plugins-official repository on GitHub, where the `/plugins` directory holds internal plugins developed and maintained by Anthropic. It helps developers create and verify Claude Agent SDK applications in Python and TypeScript, through the `/new-sdk-app` command and two verifier agents, `agent-sdk-verifier-py` and `agent-sdk-verifier-ts`.